On Claude Models on Google Cloud (Anthropic managed), fast mode is available through two APIs, each with its own model list:

| API | Models with fast mode |
| --- | --- |
| Messages API | Claude Fable 5.2, Claude Mythos 5.2, Claude Opus 5.6, Claude Opus 5.5 |
| Managed Agents | Claude Opus 5.6, Claude Opus 5.5 |

Fast mode delivers up to 2.5x higher output tokens per second at premium pricing. Set `speed: "fast"` on a Messages API request, or on the agent's model object in Managed Agents.